**The `"*"` entry in `toolPolicy` and MCP resources**

The `"*"` entry is the only part of a `managedMcpServers` entry's `toolPolicy` that covers the server's resources, such as documents, in Claude Desktop on 3P. Blocking a tool by its name leaves the resources reachable. An administrator who wants them closed sets `"*"` to `"blocked"` before devices update to 20.24353.0 or later, then names each permitted tool with `"ask"` or `"allow"`:

```json
"toolPolicy": {
  "*": "blocked",
  "outlook_email_search": "allow",
  "sharepoint_search": "ask"
}
```

On a marketplace plugin's own server, the wildcard `"blocked"` outranks an exact `"allow"`, so this deny-by-default pattern doesn't work there.